**Q: My request to look up a skill on the Claude API failed with a 400. The status alone doesn't tell me much, so where do I find the specific reason, and what might it be?**

Read `error.details.error_code` in the response body. The beta Get Skill endpoint (`GET /v1/skills/{skill_id}`) has two specific codes that can appear there: `claude_code_key_creator_not_member` and `organization_on_hold`. Both arrive with HTTP status 400, so the status can't distinguish them and your handler has to check the code. Those two aren't the only failures possible. Any Claude API method, Get Skill included, can also return the general HTTP errors, so keep a fallback branch for responses that match neither code.